Tier tasks for an Illustrative Mathematics lesson should follow the lesson's real structure without copying student-facing text verbatim. The `k12-lesson-differentiation` skill has Claude gather three things for this: activity names and sequence, problem types and unknown positions addressed, and discourse moves. The right lesson has to be settled beforehand, so when `find_curriculum_lessons` yields several candidates, the teacher is shown each `fullOrdinalName` and `lessonName` and asked to confirm. The materials then come from this Learning Commons Knowledge Graph call:

```
find_materials_for_lesson(lessonIdentifier, materialSource=["lesson", "activity"])
```